Opening a provider's connection instructions is not where a Claude API developer starts. Two things come earlier: the developer goes through the documentation for that particular server, then confirms possession of whichever authentication credentials it requires. The developer should also trust the server and have checked its security practices and terms. These preparations precede the company's instructions whenever Claude is connected, by way of the Anthropic MCP connector API, to a remote MCP server, a server that offers tools and services remotely through the MCP protocol.